**Briefing: receiving an AI Policy Monitor sweep report**

**What it is.** "AI Policy Monitor — Sweep Report" is the output template for sweep mode in the `policy-monitor` skill, part of the ai-governance-legal plugin in anthropics/claude-for-legal. The report shows where a company's AI policy has fallen behind its practice.

**What it draws on.** The skill instructs Claude to read AI Impact Assessments (AIAs), triage results marked CONDITIONAL or APPROVED, signed or approved vendor AI reviews, and changes to the use case registry, which lists approved, conditional and never use cases.

**How it is laid out.** The header carries the date, the number of files scanned, the number that are new since the last sweep, and separate counts of REQUIRED and ADVISABLE gaps. Five sections follow:

1. REQUIRED updates, where going without a change would materially misrepresent practice
2. ADVISABLE updates, where the policy is silent but not in conflict
3. No action needed, listing outputs in which no gaps were found
4. Use case registry sync, suggesting entries for approved use cases that the registry lacks
5. Next steps

**When to act.** The next steps checklist asks for decisions on REQUIRED updates before the associated use cases go live. If a use case is already live, the decision is needed immediately. ADVISABLE updates are less urgent and can wait for the next policy refresh.

**Who should see it.** The template opens with a warning about distribution. The AIAs, triage results and vendor AI reviews behind a sweep carry the plugin's privilege/confidentiality marking, and the sweep inherits that status. Forwarding gap findings outside the privilege circle can waive privilege on the underlying assessments, so recipients should be chosen deliberately.